SmartBear, a plugin in the Claude marketplace on claude.com, names nine SmartBear tools that it connects Claude to: BearQ, BugSnag, Collaborator, PactFlow, QMetry, QTM4J, Reflect, Swagger and Zephyr. The listing introduces these names with the word "including", so the nine are given as members of the set rather than as a stated total. Claude reaches them through the SmartBear MCP server.